`anthropic-version` and `anthropic-beta` are the two optional headers of Create Service Account Workspace Member, the beta Claude API endpoint at `POST /v1/organizations/workspaces/{workspace_id}/service_accounts` that adds a service account to a workspace. `anthropic-version` takes a string, while `anthropic-beta` takes an array of `AnthropicBeta` values. In curl, the version header can be written like this:

```bash
-H 'anthropic-version: 2026-10-21'
```